**Q: Called my Claude Code skill with too few arguments and a raw `$1` showed up in the prompt. Shouldn't it be blank?**

That depends on the placeholder type. When no argument exists at a placeholder's position:

- An **indexed placeholder**, such as `$1`, stays as literal text.
- A **named placeholder**, such as `$issue`, expands to an empty string.

Your `$1` refers to the second argument, so it remains as written when you pass only one.

The difference also affects a fallback. Claude Code appends `ARGUMENTS: <your input>` to the skill content when you pass arguments but no placeholder receives one. With nothing at its position, a named placeholder still counts as having received an argument, while an indexed placeholder doesn't.